A legal operations analyst is building a template to receive proof tables for both patent disputes and ordinary civil suits, and she needs to know whether the columns match.

They differ. The example markdown tables in the `/claim-chart` skill, in the Litigation Counsel plugin of Anthropic's claude-for-legal repository, use these headers. Patent mode:

```markdown
| [#] | Element (verbatim) | Accused feature | Evidence (pin-cited) | Mapping | State | Verified |
```

Civil mode:

```markdown
| [#] | Element | Evidence supporting (pin-cited) | Evidence contradicting | Strength | State | Verified |
```

Both begin with a number and end with State and Verified. The patent example quotes the element verbatim and pairs it with an accused feature and a mapping. The civil example splits evidence into supporting and contradicting and adds a Strength rating. A pin cite points to an exact location, such as `[Smith Decl. ¶ 12]`.